No custom integration code is needed to connect Claude with nCino Mortgage user administration, according to a listing in the Claude marketplace. That listing pairs the claim with the plugin's foundation: "Built on the open Model Context Protocol, it connects with no custom integration code." The plugin being described is nCino Mortgage Admin MCP, which administrators use to manage users and org structure through conversation.